**Q: Our onboarding doc says "Developers can see Usage in the Claude Console, but only others can see Cost." It also says Usage won't show rate limit errors. Accurate?**

Both statements are out of date. Since June 23, 2025, users with the Developer role in the Claude Console have been able to open the Cost page. Before that date your doc was right: the Developer role included the Usage page and excluded the Cost page.

The Usage page changed a month earlier. On May 22, 2025, it gained minute-level and hour-level granularity, along with 429 error rates. A 429 is the Claude API's `rate_limit_error`, so a developer chasing those errors got a view of their rate on the Usage page itself.